# Line by line: a Python `agents.create` call with dynamic workflows

Dynamic workflows let an agent in Claude Managed Agents (beta) write a program that runs many agents in phases. The server carries that program out in the background as a workflow run. This call creates such an agent:

```python
agent = client.beta.agents.create(
    name="Contract Reviewer",
    model="claude-opus-5-6",
    system="You review contracts. When you're asked to review more than a few contracts, start a workflow run that reads them in parallel and combines the findings. Review one or two contracts yourself, without a run.",
    tools=[{"type": "agent_toolset_20260401",
            "default_config": {"permission_policy": {"type": "auto"}},
            "configs": [{"name": n, "enabled": False} for n in ("web_fetch", "web_search")]}],
    multiagent={"type": "multiagent_20261001", "workflows": {"type": "enabled"}},
)
```

**`system`.** The prompt draws the line between big and small jobs. The agent starts a run when its system prompt says the task calls for one, so a stack of contracts becomes a parallel run with combined findings, while one or two contracts are reviewed directly.

**`tools`.** The agent receives `agent_toolset_20260401` with `auto` as its default permission policy. The list comprehension expands to two entries that switch off `web_fetch` and `web_search`.

**`multiagent`.** Only `workflows` is written out. On create, each omitted member takes its default, so this agent also has `subagents` enabled and `advisor` disabled. Because `workflows` itself defaults to enabled, `{"type": "multiagent_20261001"}` alone would turn workflows on as well, but stating the member explicitly is the recommended form.

The SDK sends the `managed-agents-2026-04-01` beta header on `client.beta.agents` calls automatically, and Python needs SDK 1.13.0 or later for the block's types. Amazon Bedrock accepts only the older `coordinator` type for `multiagent`, so this block does not apply there.